An online furniture shop gave its support agent two tools of its own, one to look up orders and one to cancel them. A customer wrote "cancel it", and the call arrived at the shop's backend with no check along the way.

Custom tools in Claude Managed Agents (beta), which the application itself runs, default to the permission policy `always_allow`. That passes every call to the application unchecked. The recommended policy is `auto`, where the server evaluates each call and can allow it, deny it or pause it for approval. That suits the order lookup.

Use `always_ask`, which holds the call for approval, if the tool's effects cannot be undone or if relayed end-user text alone should not make it run. The cancellation tool belongs here. The backend has a part to play as well: because it executes custom tools, it should run only the calls that are allowed.